An agent in a Claude Managed Agents deployment (beta) can be allowed to continue working and answer messages while its tool calls are still running. The setting affects future sessions and takes hold from the next run. Turning it on with `enabled` has a condition: if any model that the agent can use lacks support for async tools, the Claude API answers with a 400. Null is not an accepted value, while omission leaves things as they are. The setting is the `async_tools` parameter of the Update Deployment endpoint, `POST /v1/deployments/{deployment_id}`.